**How long tools loaded by tool search stay available**

Tool search in the Claude Agent SDK loads tool definitions into context when the agent searches for them, and those tools remain usable on subsequent turns. They do not last indefinitely. Their availability ends when the SDK compacts the messages in which the agent discovered them. After that compaction, the agent has to search for the same tools again the next time it needs them.